A platform engineer named Tomasz wrote a nightly script that drops Claude models from his company's internal menu once their shutdown date has passed. One morning it removed a model that a team was still calling successfully.

His script compared `retires_at`, the scheduled retirement date returned by the Claude API's List Models endpoint (`GET /v1/models`), with today's date. That comparison is the wrong test. When a `deprecated` model shows a `retires_at` in the past, its retirement is overdue; it has not necessarily happened.

The field to check is `lifecycle`, which is `active`, `deprecated` or `retired`. A `deprecated` model stays callable for organizations with existing access, while a `retired` one is no longer available and inference requests naming it fail. Tomasz should remove a model when `lifecycle` is `retired`. Retired models are listed only when `retired` is requested through the `lifecycle[]` query parameter.